**Hooks in Claude Code are just shell commands, aren't they? And where does a plugin keep them?**

Shell commands are only one of five options. A hook runs something automatically at a point in Claude Code's lifecycle, for example after every file edit, and that something can be:

- a shell command
- an HTTP request
- an MCP tool call
- a prompt to a model
- a subagent

A Claude Code plugin saves its hooks in `hooks/hooks.json` at the plugin root. That means a `hooks` folder at the top level of the plugin directory with a file named `hooks.json` inside it. After adding the file, run `/reload-plugins` or start a new session so that Claude Code loads it.